Priyanka, a freelance mobile developer, has three prospective clients in one week: a repair company, a clinic and a coaching business. Each wants video meetings inside an Android app, and she would like a starting outline for every proposal.

The partner-built Zoom plugin for Claude, kept in the anthropics/knowledge-work-plugins GitHub repository, has an Android Meeting SDK skill describing three high-level scenarios that match her clients. The first is a field-service meeting embed, in which a technician app shows the meeting in the default UI. The second is a branded healthcare consult, which begins with the default UI and phases in custom UI. The third is a training/coaching session app, built on breakout room and in-meeting chat flows. She can find all three in this file:

```
partner-built/zoom-plugin/skills/meeting-sdk/android/scenarios/high-level-scenarios.md
```